A real estate firm uses one AWS account for a staff tool that drafts listings and another for a tenant-facing help widget, both built on Claude. While applying to Anthropic, the developer is asked who each account serves, and she is tempted to click any option and fix it afterward.

This question appears in the Enterprise Frontier Safeguards (EFS, in beta) application. When an applicant links a cloud account, the Verification Portal, Anthropic's site for applying to programs, can ask whether the account is for internal use or customer use. Changing that answer later can take a support request, so a quick guess may not be something she can correct alone.

Before linking, she should confirm with the cloud admins and product team what each account actually runs, then answer for each one accordingly.